Every morning, a senior engineer faces two queues: large code changes waiting for her opinion and bug reports waiting to be sorted. She asks whether other teams have handed either job to software they built themselves.

Anthropic's "The Claude Code guide for startups" (August 20, 2026) reports that some startups built custom agents for code review, testing and CI (continuous integration). Two examples match her queues.

At Translucent, founder Jack O'Hara named the "Translucent code reviewer" as his favorite agent. It fans out across a change, reviews it from multiple angles, and synthesizes the results "the way one of our senior engineers would but faster than any one person could."

At Clay, co-founder and CEO Kareem Amin said the company built an agent that handles bug triage, "from first pass to suggesting code changes for fixes." The guide says these startups gave considerable attention to building loops rather than just deploying code.